Code that uses Anthropic Sandbox Runtime (srt) as a library on Windows can count on a startup check: when the sandbox account or the Windows Filtering Platform (WFP) fence is not live, `SandboxManager.initialize()` fails with an actionable error. With the install done, that call and the `srt` command-line tool behave as on other platforms. Installing or removing the sandbox from a program is also possible, through two exported functions named `installWindowsSandbox()` and `uninstallWindowsSandbox()`.